**EFS and the review responsibility**

Enterprise Frontier Safeguards (EFS), in beta on Claude Platform, always runs with Anthropic Human Review off. You don't switch it off separately, because the Claude Console does so for the workspace at the moment you save the EFS settings. From then on, your organization is responsible for reviewing any Safety Cases that Anthropic sends you. Part of setup is therefore deciding which person or people on your team will do that review.